**Choosing a permission policy in Claude Managed Agents**

A permission policy decides what happens when an agent calls a tool. Claude Managed Agents has three: `always_allow`, `always_ask` and `auto`. They can govern the built-in agent toolset (`agent_toolset_20260401`), MCP toolsets (`mcp_toolset`, which exposes the tools of a connected MCP server) and custom tools, which your own application runs.

| If you want | Choose | Default for |
|---|---|---|
| Calls to execute automatically | `always_allow` | Agent toolset, custom tools |
| To approve each call yourself | `always_ask` | MCP toolsets |
| The server to judge each call | `auto` | Neither toolset kind |

Pick `always_ask` when every call should wait for your decision. The session emits `session.status_idle` with `stop_reason.type: requires_action` and stays paused until your application sends a `user.tool_confirmation` event.

Pick `auto` for the agent toolset, where it is the recommended policy. The server considers the tool, the input and the session content so far, then runs the call, denies it, or pauses for your approval. You have to set it explicitly.

For an `mcp_toolset`, keep the `always_ask` default unless fewer approvals are specifically wanted. With `auto` there, calls to a third-party service can run while nobody reviews them.

Custom tools need extra handling under any policy. Because your application is the executor, it must act on the outcome itself. Under `always_allow`, for instance, the call is delivered to your application marked `allow`, and your code then runs the tool.